`write:plugins` is the scope that an Admin API key needs in order to call the Update Plugin Marketplace endpoint, `POST /v1/organizations/plugin_marketplaces/{marketplace_id}`, in the Claude API's Plugins API. An Admin API key with that scope is the credential the endpoint accepts. With it, a Claude Enterprise organization can set the default installation setting of one of its own plugin marketplaces. A curl request can send the key in this header:

```bash
-H "Authorization: Bearer $ANTHROPIC_API_KEY"
```